Many questions, one upload: a loop over prompts can point every Claude request at the same stored product manual. The file is sent before the loop begins, and only its ID appears inside each message.

```python
manual = client.files.upload(file=Path("manual.pdf"))

for question in ["How is the unit installed?", "What does the warranty cover?"]:
    response = client.messages.create(
        model="claude-opus-5-6",
        max_tokens=16000,
        messages=[{"role": "user", "content": [
            {"type": "text", "text": question},
            {"type": "document", "source": {"type": "file", "file_id": manual.id}},
        ]}],
    )
```

This is the two-step Files API pattern in the Anthropic Python SDK (version 0.124.0 or later, with no beta header): `client.files.upload`, then `client.messages.create` with a `file_id`. Google Vertex AI and Amazon Bedrock don't provide it.